**I spend most of my day in Claude Code and would rather not keep jumping over to Postman. Is there a way to bring Postman into it?**

Yes. Postman released three integrations that carry its API context into developers' agentic workflows: a Claude Code plugin, a Claude connector, and a Claude skill. With them, developers working in Claude Code or Claude.ai can test APIs by running Postman collections, generate idiomatic client code, and keep Postman workspaces in sync with their codebase. Anthropic's case study on Postman notes that all of this happens without leaving the developer's preferred environment. These integrations are offered in addition to Agent Mode, Postman's own Claude-powered AI assistant.